Priya runs a small design studio and is trying out Anthropic's email-agent demo, part of the claude-agent-sdk-demos repository. She wants a chat button that nudges a late-paying account, and she would rather adapt a working example than begin with an empty file.

The demo's action-creator skill ships three example template files for common patterns. An action template is a TypeScript file defining a reusable operation that runs when a button is clicked in the chat. The three examples are:

- `templates/send-payment-reminder.ts` sends invoice reminders to a specific vendor.
- `templates/forward-bug-report.ts` forwards bugs to engineering with AI analysis.
- `templates/archive-old-newsletters.ts` archives newsletters from specific sources.

For Priya's goal, `templates/send-payment-reminder.ts` is the closest reference. Her own template would be a new file in `agent/custom_scripts/actions/`, written for the particular company and workflow she has in mind.